"Structured outputs" covers two Claude API features: JSON outputs (`output_config.format`), which control the format of Claude's response, and strict tool use (`strict: true`), which holds tool inputs to their schemas. There is no structured outputs tool to declare. The capability enhances the Messages API's response format, its tool parameter validation, or both. Its promise of valid, parseable output has a condition attached: the response must finish normally. A refusal or a reply that stops at `max_tokens` may fall outside the schema.